More than 20 software engineers and data scientists were actively using agentic development tools at an Australian biomedical research institute where use of Claude reached beyond research into operations and administration. Anthropic reported both the headcount and the institute-wide adoption in a customer Q&A about the Garvan Institute of Medical Research, an interview with three of its senior scientists about how Claude is changing their teams' approach to science.